Priya writes outreach emails for a logistics company, and her manager keeps sending them back with the note "this doesn't sound like us." The company already has written guidance on how it communicates, but her AI-drafted emails ignore it.

Tribe AI's Brand Voice plugin for Claude Cowork includes a command for this: `/brand-voice:enforce-voice`. Its description reads "Apply brand guidelines to content creation." The command takes one argument, shown in its hint as `<content request>`, which is a description of what the user wants written. Priya could type:

```
/brand-voice:enforce-voice a follow-up email to a prospect who attended our webinar
```

The command then instructs Claude to load her brand guidelines and apply them to that request, so the draft is produced under the company's guidelines from the start.